A two-person team runs a recipe-planning connector with about thirty tools, published as a remote MCP server in the Claude connector directory. They have time to fix only one tool this week and have been guessing which from support emails.

The Usage by tool table in the developer portal at claude.ai/directory/manage gives them evidence. For the server's top 15 tools by call volume, it shows 7-day calls, the overall error rate, and the tool-result error rate. A tool-result error is an MCP tool result returned with `isError: true`, as opposed to a request-level failure such as a timeout. The team can look for a heavily used tool whose error rates stand out.

With thirty tools, at least half won't be listed, since the table stops at 15. Rows with fewer than 5 calls are omitted too. The metrics are in beta and can lag by up to 24 hours.